**Briefing: Analysis and Reporting in WooCommerce Customer Support by Chatway**

**Subject.** The Claude marketplace on claude.com lists a plugin called WooCommerce Customer Support by Chatway. It applies AI to two kinds of incoming messages for WooCommerce: customer support requests and sales inquiries. This briefing concentrates on what the plugin can tell a store about its problems.

**Claimed findings.** By the listing's account, the plugin identifies payment failures, checkout issues and lost sales opportunities, and it generates reports for the user's WordPress developer. The listing also names day-to-day functions, which are ticket prioritization and personalized draft replies to refund, shipping and order questions.

**The analysis skill.** A skill is a component of the plugin devoted to one kind of task, and `chatway-support-insights` is the one that studies conversations for patterns. It analyzes Chatway customer conversations and identifies three things: recurring issues, support trends and knowledge gaps. Its intended uses include these:

- weekly support inbox reviews
- live chat trend analysis
- support quality audits

**What the plugin works from.** Chatway conversations are the plugin's working material, and it lacks direct access to live orders. A store owner running a weekly inbox review with `chatway-support-insights` is therefore looking at patterns in customer conversations. If many shoppers wrote in about a failing payment, that could appear as a recurring issue, but the plugin could not directly check it against live orders.